**A client-side tool: where the text editor tool runs, where it is offered and how it is billed**

Claude's text editor tool is a client-side tool, meaning that it runs in the developer's own environment. Anthropic defines the schema and Claude issues commands such as `view`, `str_replace`, `create` and `insert`, but the developer's application carries them out on the files and reports back in a `tool_result` block. When a file is missing, for instance, the application is what returns "Error: File not found" with `is_error` set to `true`.

The tool is reached through one API, the Messages API, and it is available there on all models. Seven platforms offer it:

- Claude API
- Amazon Bedrock
- Amazon Bedrock (bedrock-runtime)
- Claude Platform on AWS
- Claude Models on Google Cloud (Anthropic managed)
- Claude Models on Google Cloud (Google managed)
- Microsoft Foundry

Two data handling statuses apply to `/v1/messages` requests that include the `text_editor` tool. The first is zero data retention (ZDR): the tool is eligible, with the qualification that restrictions apply to Covered Models. A developer therefore cannot read "available on all models" as "ZDR without restriction on all models". The second is HIPAA readiness, for which the tool is also eligible on that endpoint.

Billing works as it does for other tools used with Claude. The input and output tokens of a request are charged at the standard prices of whichever Claude model is called, and the tool contributes a fixed quantity of additional input tokens beyond the base tokens. The size of that addition depends on the model generation, so the choice of model sets both the price per token and the tool's overhead.